**Aren't thinking and effort just generation knobs? How could they touch caching?**

*I assumed only the text of my tools, system prompt and messages mattered for a cache hit.*

They matter too. On the Claude API, thinking and effort settings are rendered into the prompt, and prompt caching is a prefix match on the exact bytes of that rendered prompt. Two requests with identical system text but different `thinking` or `effort` values may therefore not share an entry.

The consequence shows up in pre-warming. Suppose someone changes `effort` in production and forgets the `max_tokens: 0` warm-up call. That call can go on writing an entry, at the normal cache-write charge, that production requests never read. Send the warm-up with the same values production uses.